Claude in Outlook, part of the Claude add-in for Microsoft 365, can prepare a meeting invite on request. Given an instruction such as "Find 30 minutes with the team before Thursday," Claude drafts the invite with the attendees included. The invite is not sent at that point; it waits until the user clicks Send.